Retryable failures in the Anthropic TypeScript SDK fall into two groups. The first is connection errors and timeouts. The second is a set of status codes from the Claude API: 408 Request Timeout, 409 Conflict, 429 Too Many Requests, and any 5xx server error. The status code is not always decisive, though. When a response includes the `x-should-retry` header, set to `true` or `false`, the SDK obeys that header in place of the status.